**Q: For developability I'll just hold my Binder Gauntlet miniproteins to antibody cut-offs like the Therapeutic Antibody Profiler. That works, doesn't it?**

Not according to the Binder Gauntlet back-tests page. It says there is no validated computational developability rule set for de novo miniproteins. Antibody rule sets, such as the Therapeutic Antibody Profiler and clinical-stage assay panels, are calibrated on IgGs and do not transfer to 6–13 kDa helical bundles. Instead of a threshold, the page supplies a public reference panel of marketed, clinical-stage and research small proteins with computed descriptor ranges. Part B of the `binder-gauntlet` skill (its Principle 4) computes the same descriptors for your designs and reports them beside the panel. Nothing in the panel is a pass line.